**If I share my Claude chats for training, will I get profiled or marketed to?**

*I'm on Claude Pro and thinking about letting Anthropic use my conversations. Does that turn into ad targeting or get sold on?*

No. For consumer plans such as Claude Free, Pro and Max, including Claude Code used from those accounts, Anthropic says the chats and coding sessions you allow it to use serve solely to make Claude better for everyone. It does not use that personal data to contact people, build profiles of them, try to sell or market anything to them, or sell the information to a third party. The same four commitments cover personal data that turns up incidentally in Claude's wider training data, such as material from the public Internet.